When auditing a script for Admin API calls that need an `org:admin` access token by default, look for anything that alters access to the Claude Console organization. Under `/v1/organizations`, that means inviting (`POST /invites`), changing or removing a member (`POST` or `DELETE /users/{user_id}`), adding someone to a workspace (`POST /workspaces/{workspace_id}/members`), changing or removing a workspace member (`POST` or `DELETE /workspaces/{workspace_id}/members/{user_id}`), and enabling a key (`POST /api_keys/{api_key_id}/enable`, or `POST /api_keys/{api_key_id}` with `"status": "active"`). Together these are the people-and-access sensitive actions.